**Five wrong assumptions that stall a Linked billing build**

Linked billing (beta, Claude API) lets a customer approve your OAuth app so that their Claude organization pays for requests you send. Each approval ties that organization to one of your user profiles, your records for customers.

**"Any teammate can click approve during testing."** The approver needs the Admin or Billing role in the test customer's organization. Before your app is live, that person's Claude email address must also be on the app's **Test users** list, since nobody else can link it.

**"We can give each department its own profile on the same organization."** Within one app, an organization links to just one of your profiles, and a profile to just one organization. Work out the pairing before the first customer links.

**"A second approval will move the organization to the new profile."** It won't. If the customer selects an organization that another of your profiles already holds, the approval is refused with `user_profile_already_linked`.

**"An old API key in the environment is harmless once federation is configured."** SDK and CLI code authenticates as your operator service account through federation, but `ANTHROPIC_API_KEY` takes priority over it, and so does `ANTHROPIC_AUTH_TOKEN`. Unset both there, and set `ANTHROPIC_AUTH_TOKEN` only where cURL requests run.

**"One JWT from our identity provider covers everything."** Calls to `auth.claude.com` use a client assertion, a JWT for the app's **Expected audience**. The federation JWT usually needs a different audience. Store the first in the file named by `CLIENT_ASSERTION_FILE` and the second in the file named by `ANTHROPIC_IDENTITY_TOKEN_FILE`.